`type: "user.message"` identifies an event that delivers text to a running Claude Managed Agents (beta) session. In the TypeScript SDK, `client.beta.sessions.events.send` takes the session ID and an object with an `events` array. The message event's `content` is itself an array, and each text block in it has `type: "text"` and a `text` string. The session's event stream should be open before this call is made.

```typescript
await client.beta.sessions.events.send(session.id, {
  events: [
    {
      type: "user.message",
      content: [{ type: "text", text: "Review the auth module" }],
    },
  ],
});
```